Dev is a data analyst who signs in to Claude Code with his claude.ai account. A plugin he depends on came from `claude-community`, a deprecated marketplace whose plugins may stop loading, and he wants to keep it working.

His route is the plugin's copy on claude.ai. He adds the plugin to his account at claude.ai/plugins and starts Claude Code again, which downloads it in the background. To confirm the download, he runs this in his shell:

```
claude plugin list
```

He looks under `Synced from claude.ai` for an entry of the form `<plugin>@synced`. That entry can show as not loaded at first, which lasts until the community copy is disabled. Dev finishes with `claude plugin disable <plugin>@claude-community`, and his next session loads the claude.ai copy.